Delivery on a Model Context Protocol (MCP) subscription stream is opt-in under specification version 2026-07-28. Any notification type that the client did not explicitly ask for is one the server MUST NOT send. The client states its choices at the moment it opens the subscription, by listing the event types it wants to receive. That list goes in the `notifications` filter within the `params` of its `subscriptions/listen` request.